A grocery-ordering helper visits many stores, each with a different layout. The developer keeps a hand-written list of selectors for every store's search box and cart button, and the list breaks whenever a site is redesigned.

Claude Platform's browser use tool (`browser_toolset_20260801`) lets Claude ask for an element by describing it. The `find` member takes a `query` in natural language, such as `"search field"` or `"add to cart button"`, plus an optional `tab_id` that defaults to the active tab:

```json
{ "query": "add to cart button" }
```

The result lists up to 20 matching elements in the same tagged format that `read_page` uses, where each element has a reference such as `[ref_2]`. Members such as `left_click` accept a referenced element as their target.

Because this is a client toolset, the developer's application does the matching in its own browser and keeps the result within 20 matches.